Underneath the Zoom Meeting SDK's Electron wrapper is the native Meeting SDK, with Node addon bridges as part of how the wrapper is built on it. Within Electron, the architecture follows a model of services, controllers and events. Both descriptions come from the skill for embedding Zoom meetings in Electron desktop apps, which ships in the partner-built Zoom plugin in Anthropic's knowledge-work-plugins GitHub repository under the name `zoom-meeting-sdk-electron`.